A developer at a payroll software company is starting a support agent on the Claude API. Some chats are one-line questions, while others trace a pay discrepancy through twenty messages and several steps. The developer has a budget to respect and does not know which model to try first.

Model choice for a Claude customer support agent is a trade-off among three things: cost, accuracy and response time. The recommended starting point for balancing all three is Claude Opus 5.6. It also covers the hard end of the payroll queue, since Claude Opus 5.6 suits even the most complex support scenarios, those that need deep reasoning across long, multistep conversations. If its replies later prove too slow, lower the effort level first, and try Claude Haiku 5.5 when retrieval-augmented generation, tool use or long prompts still hold things up.